Availability of risk detection varies across self-hosted Claude Managed Agents servers. The feature has Claude Haiku 5.5 review agents' sessions every day, alerts you to high-risk behavior, and can pause risky agents automatically, but some servers can't run it. Check the risk detection availability details for the server you operate.